Priya maintains a desktop coding assistant that acts as a Model Context Protocol (MCP) client. A connected server sometimes asks her app to run a language model prompt, and sometimes that model call fails. She has been writing retry logic that resends the original call with an error note attached, afraid the server would otherwise hang.

These requests use MCP Sampling, through which servers obtain LLM completions via the client. Under the 2026-07-28 specification her extra code is unnecessary. When an error occurs during a sampling request, the client does not have to replay the initial call carrying an error message, because with the `InputRequiredResult` pattern the server isn't waiting on a reply.

Sampling is deprecated as of protocol version `2026-07-28`. New implementations SHOULD NOT adopt it, and existing ones SHOULD migrate to integrating directly with LLM provider APIs.